**"Waiting on human review from any person (1/2)"**

**Waiting on human review from any person (1/2)** is a title of the **Claude Approvals** check on a GitHub pull request. It means you should ask someone with write access to approve. The first number is the approvals counted so far and the second is the approvals that the policy asks for; the author usually counts as one already. The title can omit "from any person", or name the people or team that a rule asks for. If it names people or a team without "any person", only their approvals are in the numbers.